**During `/claude-security:threat-model`, Claude asked whether it may read my connectors. Any downside to saying yes?**

There are two risks to weigh. First, when Claude searches your connectors, its search terms leave your machine, and those terms can include words taken from your scan report, which Claude reads while drafting the threat model. Second, what Claude reads in a connector can mislead it. Text that you paste into the Claude Code session carries that same risk of misleading it.

Claude asks what else it may read, so connector access is your choice in this Claude Security plugin command. Whatever you allow, check the draft threat model before saving it, because a wrong statement there can hide a vulnerability from a later scan.